**Cowork keeps asking for write-tool approval on every task**

An Enterprise organization can put a connector's write tools at "Always allow" in both the organization-wide tool policy and all custom roles, and members in Claude Cowork will still have to approve them task by task. They'll also see "Allow for all tasks" grayed out. Editing roles won't change this, since a separate gate for write-capable tools sits outside role grants and starts in the off position. To lift it, turn on the Cowork organization setting named Allow "Always allow" for connector tools.